How many separate deliverables does a cruise line's shore-excursion project need? The developer's planning sheet has six rows: port guidance, a reusable prompt, a helper for itinerary checks, an automatic step, a link to the booking system and a small terminal program. She expects six rollouts.

One Claude Enterprise plugin can carry all of it. A plugin is a package that extends Claude for an organization's members, and it holds any combination of six component types. Her rows map onto them in order: skill, command, agent, hook, MCP server (Model Context Protocol) and CLI.

Nothing requires all six, so she could ship only a skill and an MCP server. She uploads the package with `POST /v1/organizations/plugins`, using an Enterprise Admin API key with `write:plugins`. The Plugins API is unavailable to Claude Platform (Claude Console) organizations and to organizations with HIPAA readiness enabled.